**A conversation before a latency hillclimb**

Two engineers are about to hill-climb a Claude-powered agent, which means iterating on it against a fixed eval. The agent delegates work to subagents.

**Mara:** I assumed we would push accuracy up.

**Dev:** That's one of four goals, and the one recommended when an eval is new and the score has obvious room. The others are cutting cost per request, cutting latency, and moving to another model and recovering the headline metric there. The loop runs differently for each, so we pick first. Our complaint is slowness, so the goal is latency, with accuracy held within noise of baseline.

**Mara:** We never chose latency as a display column when we built the eval.

**Dev:** The goal forces it. `latency_s` has to be in `perf_fields` in `_state.json`, the loop's state file. A cost goal does the same for `cost_usd`. The goal itself goes in that file too:

```json
"approve_each_round": false,
"goal": {"target": "latency_s", "direction": "lower", "hold": ["accuracy"]}
```

**Mara:** Why write it down? We both know it.

**Dev:** A resumed session doesn't. Without the record, it can silently go back to climbing the score.

**Mara:** Then round 1 changes `effort`.

**Dev:** After one check. We confirm that what we're tuning, whether model, effort or prompt, reaches every subagent, and that the traces capture the subagents' turns. If the setting silently fails to propagate, each round we spend on it changes nothing.